**Naming the format in a Claude Tag digest prompt**

A recurring Claude Tag project digest in Slack should have its format named in the prompt that schedules it. Spelling out the sections makes every digest come back in the same readable shape. This prompt names three sections: what moved, what's blocked, and what's untouched.

```text
@Claude every weekday at 5pm, post a project digest: what moved today, what's blocked, and what hasn't been touched in three days.
```